**Recipe: stop a Go worker when the Claude Messages API reports a spend cap**

Two kinds of limit govern a Claude API organization. A rate limit counts requests: it is the most API requests allowed over a defined period. A spend limit counts money: it is the most an organization can be charged for API usage in a month. Exceeding a rate limit and reaching the usage tier's monthly spend cap both produce HTTP 429 with error type `rate_limit_error`, so a worker cannot choose its reaction from the status and type alone.

The spend-cap response differs in two ways. It has no `retry-after` header, and on the Messages API its `error.details.error_code` is `enforced_spend_limit_reached`. This function checks the second signal using only Go's standard library:

```go
type apiError struct {
	Error struct {
		Type    string `json:"type"`
		Message string `json:"message"`
		Details struct {
			ErrorCode string `json:"error_code"`
		} `json:"details"`
	} `json:"error"`
}

func spendCapReached(status int, body []byte) bool {
	if status != 429 {
		return false
	}
	var e apiError
	if err := json.Unmarshal(body, &e); err != nil {
		return false
	}
	return e.Error.Details.ErrorCode == "enforced_spend_limit_reached"
}
```

When `spendCapReached` returns true, park the pending jobs and notify a person. Resending is wasted effort: every retry fails, the Claude SDK's automatic ones included, until access resumes. That happens at 00:00 UTC on the first day of the next month, or sooner if the organization gets a higher limit, for example by moving to a higher tier.

When it returns false for a 429 and the response carries `retry-after`, wait that many seconds and send the request again.